**A teammate says the `ekey_` IDs arriving at our Anthropic webhook endpoint are API keys. Is that right? And what's `estrg_`?**

An `ekey_` ID identifies a customer-managed encryption key (CMEK), not an API key. Organization webhooks, a beta feature of the Claude API, take their event names from Admin API vocabulary, where such a key is an "external key" and a customer-owned storage bucket is "External Storage".

| Resource | Event types | `data.id` prefix |
| --- | --- | --- |
| Customer-managed encryption key | `external_key.failed`, `external_key.recovered` | `ekey_` |
| Customer-owned storage bucket | `external_storage.failed`, `external_storage.recovered` | `estrg_` |

These four names are the ones to list in an endpoint's `enabled_events` when you create or update it. In the handler, `data.type` holds the event name and `data.id` says which key or bucket is meant.